While adding type hints to a reporting service, Rafael searches `claude_agent_sdk` for classes that describe what each built-in tool returns. He finds nothing to import, and his parser crashes when an expected key is missing.

The Python Agent SDK does not export the input and output schemas of built-in Claude Code tools as types. The schemas describe the structure of tool inputs and outputs in messages, and a tool's output is the value read from `UserMessage.tool_use_result`.

Two rules shape his parser. Key names appear exactly as Claude Code emits them, so the `Agent` tool's output has `agentId` and `totalDurationMs` in that spelling. A key documented as `| None` with a "present when" or "optional" comment is omitted when it doesn't apply, so he reads it with `.get()`:

```python
def worktree_of(result: dict):
    # result: the Agent tool's UserMessage.tool_use_result
    return result.get("worktreePath")
```